**A proxy that stopped working after a dependency bump**

A warehouse inventory assistant runs on Node.js 22 and reaches the Claude API through a local proxy. Someone upgrades `undici` to version 8, and the proxy setup breaks.

The version is the cause. The Anthropic TypeScript SDK (`@anthropic-ai/sdk`) uses the built-in `fetch`, and on Node.js 22 and 24, `ProxyAgent` from `undici` 8 doesn't work with it. Install version 7 explicitly:

```bash
npm install undici@7
```

Then create the agent with the proxy's address and pass it as `dispatcher` inside `fetchOptions`, the client option for custom `fetch` settings:

```typescript
import * as undici from "undici";

const proxyAgent = new undici.ProxyAgent("http://localhost:8888");
const client = new Anthropic({
  fetchOptions: {
    dispatcher: proxyAgent
  }
});
```

This form is specific to Node.js. Bun and Deno configure proxies through other `fetchOptions` fields.